**`SELF_HOSTED_AGENT_PROXY_SECRETS_FILE` on a Linux VM**

`SELF_HOSTED_AGENT_PROXY_SECRETS_FILE` is the environment variable that points Claude Code's self-hosted Agent Proxy at its secrets file. On a Linux VM, set it in a drop-in file for the proxy's systemd unit. Open the drop-in:

```bash
sudo systemctl edit agent-proxy
```

Add these lines and save:

```ini
[Service]
Environment=SELF_HOSTED_AGENT_PROXY_SECRETS_FILE=/etc/agent-proxy/secrets.yaml
```

Then restart the proxy:

```bash
sudo systemctl restart agent-proxy
```

A file that doesn't parse stops the proxy from starting, so check that it started right after the restart.